A repository maintainer opens a folder of images captured by a coding agent and wants to tell which issue each belongs to and what it shows. The Canopy build plan, in Anthropic's archived `riv2025-long-horizon-coding-agent-demo` repository, gives the agent a naming scheme for its Playwright screenshots.

Files are organized by issue, following the pattern `screenshots/issue-$ISSUE_NUMBER/<name>-<hash>.png`. The name is descriptive and in kebab-case, meaning words joined by hyphens, and says what the screenshot shows. A short unique hash follows it, generated with this expression or something similar:

```bash
$(date +%s | tail -c 7)
```

The plan's own examples, both for issue 87, are `screenshots/issue-87/homepage-initial-a1b2c3.png` and `screenshots/issue-87/counter-test-d4e5f6.png`.